Before reusing a per-task cost in a Claude Platform budget estimate, check when it was priced and who measured it. A figure with no special note uses the US dollar list prices of the time its benchmark was run. A result whose reference names no other origin came from a run inside Anthropic. Both conventions govern the benchmark numbers in "Optimizing for cost and intelligence," Anthropic's guide to balancing spend and quality.